The table guidelines of the Pitch Agent's pitch-deck skill, in Anthropic's anthropics/financial-services repository, set column alignment by data type. Text columns are left-aligned, both header and content. Numeric columns are center-aligned or right-aligned, and headers should align with their column content. On width, a table should fill the designated section of the slide and should not float in white space.